# Audit findings: four defects in a draft loop for Claude's async tools (Python)

A developer drafted a loop for async tools, the Claude feature in which a slow tool runs in the background and its result arrives later, on models that support it. Compared with Anthropic's Python example, the draft had these defects.

**Finding 1: built on the tool runner.** The SDK's tool runner doesn't support async tools. The draft has to call the Messages API itself and cover background execution, answers to wait calls, late results, and the ending of calls that it stops.

**Finding 2: default retries.** `anthropic.Anthropic()` retries a failed request 2 times. A short API overload could use those up and end the loop while tests are still running. The example raises the limit:

```python
client = anthropic.Anthropic(max_retries=10)
```

**Finding 3: assumes exactly one result.** The draft read `take_finished(seconds)[0]`. That helper waits and collects like this, where `running` maps each `tool_use_id` to its future:

```python
futures.wait(running.values(), timeout=seconds, return_when=futures.FIRST_COMPLETED)
results: list[ToolResultBlockParam] = []
for tool_use_id, future in list(running.items()):
    if not future.done():
        continue
```

The wait ends at the first completion or after `seconds`, whichever comes sooner, and the scan then takes every done future. If nothing finished in time the list is empty and the index fails; if several calls finished, all but the first result are lost. The caller must handle a list of any length.

**Finding 4: raw report text.** The draft placed the test suite's output straight into the result's `content`. Real output from a background tool is untrusted, and its angle brackets should be escaped first.